Setting up a product launch tracker grouped into Planning, In Progress, Review and Done is one thing a user might ask for in Claude Cowork. A follow-up could add a high-priority task to that tracker, assign it to the user and move it to In Progress. A design team's request form, collecting project name, deadline and type of asset needed, is a third possibility. All three appear as suggested prompts in the marketplace listing for the monday.com plugin for Claude Cowork.